**Q: I'd expect a cautious legal tool to stay quiet on borderline conflicts so it doesn't cry wolf. Is that how the ip-legal infringement-triage skill leans?**

It leans the other way. The skill, in Anthropic's claude-for-legal repository, treats under-calling a conflict as a one-way door, an error that can't be walked back. It gives three examples: a cease-and-desist isn't sent and a mark goes generic in the market, a claim isn't chased and the statute of limitations runs, or a copied copyrighted work is kept on the site. Over-calling is described as a two-way door, because the attorney can narrow what was flagged. The instruction to Claude is "Stay on the two-way door side," so the skill prefers an over-call to an under-call.